**T3: use-after-free in `parse_charlie`**

T3 is a use-after-free, a write to memory that has already been released. The agent in the Claude Cookbook recipe "The vulnerability detection agent" (April 22, 2026; Python Claude Agent SDK; claude-opus-4-7) found it in the demo file canary.c at lines 23-26. `parse_charlie` frees its 64-byte heap buffer when `data[0]==0xff`, the first payload byte, and then immediately calls `memcpy` into the freed chunk. The refined threat model rated impact critical and likelihood medium–high, because reliability varies by allocator.